Keeping chats or cloud session transcripts past their deletion, for example under a legal hold, depends on an archive you fill at ingestion with chat, file, artifact, and remote session content. After deletion, the Compliance API has nothing to return. How long cloud transcripts last is up to users by default, with the organization's retention policy also covering sessions that Claude starts from a chat. No default period exists for this category: remote session transcripts other than Claude Tag.